Individually paused sessions from self-hosted Claude Managed Agents 0.14.0 can run again once the deployment is upgraded. If a particular session has to stay stopped, pause the agent that it belongs to, and do so before the upgrade. Consider the wider effect first: an agent-level pause stops every session of that agent, including the ones that you didn't pause in 0.14.0.